Grace, a QA engineer, meant to use Amazon Bedrock in `us-west-2`. A pasted value left a stray slash in her `AWS_REGION`, her AWS profile has no region, and Claude Code ended up in `us-east-1`.

Claude Code on Amazon Bedrock picks the region by working down a fixed order:

1. `AWS_REGION`
2. `AWS_DEFAULT_REGION`
3. the `region` on the active AWS profile, read first from the shared credentials file and then from the shared config file, which matches AWS SDK precedence
4. `us-east-1`

Any value that is not shaped like a region name counts as unset, and Claude Code moves on to the next entry. A slash, a dot or a space in the value triggers this. Grace's malformed variable was skipped, the next two entries were empty, and the fallback applied. Running `export AWS_REGION=us-west-2` fixes it, and `/status` shows the resolved region.